`permissions.denyInsteadOfPrompting` in Claude Code can be set in two places. A user sets it in their own user settings, or an organization sets it in managed settings. A repository cannot set it on the user's behalf. When its value is `true`, Claude Code denies a tool call that would have waited at a permission prompt for the user's approval, and the turn continues.